The platform group at a rail operator changed how workload identifiers are composed, so a developer adding a platform-announcement drafter can't be sure what its identifier will be until a token is issued.

That group set a custom SPIFFE ID template in Idira Secure Workload Access, the system that assigns each workload a SPIFFE ID and issues it a JWT-SVID (a short-lived token carrying the ID). For Claude API access through Workload Identity Federation, the order is to predict and then verify. The developer creates the federation rule with the ID that the template is expected to produce. Next, he decodes a JWT-SVID where the workload runs, never in a web-based decoder, and reads `sub`.

The `sub` value should be the SPIFFE ID that the rule matches. If it is the ID of the workload or its spiffe-helper but differs from the prediction, he updates `subject_prefix`.